The developers of a language-learning chat game rewrite their agent's system prompt often. To keep track, they have been renaming the agent each time, with suffixes such as "-v7" and "-v8-final", and recording in a spreadsheet which one the live game should rely on.

Claude Managed Agents already numbers these revisions. In the Anthropic Terraform provider (beta), an agent is an `anthropic_beta_agent` resource that bundles a model, a system prompt, and tools. Every change to that resource publishes a new server-side version of the agent. The resource also exports an attribute named `version`, which exists for pinning.

For a resource labeled `assistant`, an output can expose it:

```hcl
output "agent_version" {
  value = anthropic_beta_agent.assistant.version
}
```

The game team can keep one stable `name`, edit the prompt in `system`, apply, and read the exported `version` when it needs a value to pin.